**Q: We're an Anthropic partner, and our company's email domain was allowlisted on Skilljar. I take it that access carries over to Claude Academy automatically once Skilljar shuts down?**

It doesn't. A domain that was allowlisted for partner access on Skilljar is not automatically enabled on Claude Academy.

Companies in Anthropic's partner program should keep using the partner training site, anthropic-partners.skilljar.com. The site that closes in early December is a different one, anthropic.skilljar.com, Anthropic's old general course site, and its closure doesn't affect anthropic-partners.skilljar.com.